A data analyst needs to pull example ledger movements from TRES Finance by wallet, amount and date, and would rather not guess at parameter spellings.

The tres-rollup-review skill in the TRES Finance plugin for Claude Code lists verified filter names for the `subTransaction` GraphQL query:

| Intent | Filter |
|---|---|
| Wallet | `belongsTo_In: [ID]` |
| Asset by key | `asset_In: [ID]` |
| Direction | `balanceFactor: Float` (-1 / 1) |
| Min / max amount | `amount_Gte` / `amount_Lte` |
| Sender / recipient | `sender_Identifier_In` / `recipient_Identifier_In` |
| Method id | `tx_MethodId` (single) / `tx_Classification_MethodId_In` |
| Sub-transaction type | `type` / `type_In` |
| Exclude already-rolled-up | `excludeRollups: true` |
| Exclude gas/fee | `excludeGasFees: true` |
| Dates | `timestamp_Gte` / `timestamp_Lte` (DateTime) |

For her task, she combines `belongsTo_In` with the amount and timestamp pairs. Note that `asset_In` expects the asset key, and that `tx_MethodId` accepts one string while the `_In` variant accepts a list.